# init+fetch checkout on a Claude Code self-hosted runner

init+fetch is the default way a Claude Code self-hosted runner checks out a session's repository. The runner is the process that executes cloud sessions on your own infrastructure, in public beta on Team and Enterprise plans. After an init+fetch checkout only `FETCH_HEAD` exists, not the `origin/*` refs that a clone-based checkout has. Once checkout finishes, the runner creates the session's outcome branch, and the session starts on it. A custom setup that skips creating that branch can leave the session on a detached HEAD.